Each time an editable file changes during a Claude conversation, the harness can deliver the fresh version while leaving the earlier one in place. It waits for the next user message, then appends two messages back to back: an `assistant` turn calling a declared file-reading tool, and a `user` turn returning the text.

```
assistant: tool_use     id = B  (not used by an earlier pair)
user:      tool_result  tool_use_id = B
```

This is a `tool_use` / `tool_result` pair, matched through `tool_use_id`. Earlier pairs are never removed, and each version gets its own `id`.